A chief technology officer is asked by her board why the company would ever abandon the programming language its product was built in, given that the choice seemed sound when it was made.

Anthropic's code migration guide, published July 16, 2026, frames the reason as change over time. Teams launch migrations because the landscape has shifted between the initial build and the current project. The guide names three forms this takes. A known trade-off may have become limiting. A better approach may have emerged. Or the original ecosystem may be shrinking. She can test her own product against those three. The guide's example is Bun: Jarred Sumner picked Zig for its performance and simplicity, with known tradeoffs, and later migrated the project to Rust using Claude Code.